**We finished a Claude Opus 4.5 to Claude Opus 5.6 migration and want to reuse that checklist for a Claude Opus 4.1 service. What would it miss?**

It would miss two steps that exist only for Claude Opus 4.1. First, your code needs to handle the `model_context_window_exceeded` stop reason, so look at wherever it branches on `stop_reason` and add a case for that value. Second, check which version of the text editor tool the service uses, and update the tool if it's an earlier version. If the service doesn't use an earlier text editor version, the second step doesn't apply.

Much of your existing list carries over, including removing prefill and sampling parameters and replacing `output_format` with `output_config.format`.